`x-should-retry` is the response header to inspect on a Compliance API 500. A value of `false` means the failure is deterministic, and every retry fails identically. The Anthropic SDK honors the header automatically. A generic HTTP retry library that retries on every 5xx needs a rule suppressing retries in this case. In Python, with `status` as the HTTP status code and `headers` as the response headers:

```python
if status == 500 and headers.get("x-should-retry") == "false":
    retry = False
```

A 500 without `x-should-retry: false` is transient and can be retried with exponential backoff.